Before emailing the whole nonprofit that Claude now works with their OneLogin sign-in, Bridget wants proof that it does. All the forms saved without complaint, but nobody has tried it yet.

Verifying a OneLogin single sign-on (SSO) setup for Claude involves up to two checks. The first applies only if she enabled SCIM provisioning, the automatic creation of users that is available on Enterprise plans and eligible Console organizations. In that case she opens the OneLogin provisioning activity log and confirms that people were created in Claude.

The second check applies to every setup, whether on a Team plan, an Enterprise plan or a Console organization with a parent organization. Bridget asks a test user to complete an SSO login and confirms that the person lands in her organization's workspace.